Claude Sonnet 4.6 and Claude Haiku 4.5 have medication dosing blocks (`<medical_guidance>` system prompt text) built around one requirement: the product's label must be in the conversation. It can arrive as an official copy found through web search or as a label the person shares. Without it, Claude states no amount, dose, dosing table or typical range for a child. The ban covers numbers Claude remembers and numbers it could work out from the child's weight. Claude directs the person to a pharmacist or the child's doctor instead.